**Will my tool's display settings survive the trip?**

Ingrid maintains an MCP server for charting and wants to add a few display hints beside each tool's UI link. She needs to know what a TypeScript Agent SDK application will actually receive.

Claude Code passes a tool's `_meta.ui` object on unchanged, including members other than `resourceUri` and `visibility`, only if all three checks pass:

* `resourceUri` is absent, or is a string that starts with `ui://`.
* `visibility` is absent, or lists only `"model"` and `"app"`.
* The whole object is at most 4,096 characters when serialized as JSON.

If any check fails, the application receives at most a `ui` whose only member is a `visibility` array with the `"model"` and `"app"` entries the server listed. Her hints count toward the size limit.

Applications read `_meta` on `McpServerStatus` tool entries. It requires Agent SDK v0.3.280 or later and arrives only when the `init` system message's `capabilities` lists `mcp_tool_ui_meta_v1`.